Printing a link right after a Claude Managed Agents session starts gives a developer a direct way to inspect it. Before copying a ready-made link, check which workspace the API key is in. Keys in the Default workspace use the word `default` after `/workspaces/`, and all other keys need their workspace's ID in that position. With the session ID at the end, the result is the session's trace URL, built here in Ruby.

```ruby
workspace = "default" # use your workspace ID if the key is not in the Default workspace
puts "https://platform.claude.com/workspaces/#{workspace}/agents/sessions/#{session.id}"
```